Team leads keep asking Chloé, a help desk administrator, what a given role in the company's Anthropic organization lets someone do. She answers from a hand-written cheat sheet and would prefer a Rust command that looks it up.

The Anthropic Rust SDK lists the permissions of an RBAC (role-based access control) role through a beta sub-resource, `client.beta().organization().rbac_roles().permissions()`. Its one method is `list`:

```rust
// params: PermissionListParams
client.beta().organization().rbac_roles().permissions().list(params).await
```

The call takes `PermissionListParams` and sends `GET /v1/organizations/rbac_roles/{rbac_role_id}/permissions`, so each request concerns one role, identified by its `rbac_role_id`. Awaiting it returns `Page<BetaRbacRolePermission>`, a page of permission entries that Chloé's command can print in place of the cheat sheet.